**The answer exists somewhere in the company**

Fatima joined an engineering consultancy two weeks ago. She needs to know how the firm prices site surveys, and three colleagues have each pointed her to a different place. She spends her morning opening one internal system after another and running the same search in each.

Enterprise Search in Claude, Anthropic's AI assistant, fits this problem. It provides a dedicated project for searching across an organization's knowledge sources. A project in Claude is a dedicated workspace, and this one exists specifically for organization-wide search. Fatima can go to that project and ask her pricing question there, in place of searching each source separately. Enterprise Search differs from Claude's Research feature, which conducts systematic, multi-source investigations; Enterprise Search is the choice when the goal is searching what her own organization knows.